**Can I run Anthropic Interviewer through the API for my team's customer research?**

No. Anthropic Interviewer is a research survey tool that runs on Anthropic's consumer products, such as Claude Free, Claude Pro, and Claude Max. It is not currently available for Anthropic's commercial products, and both the Anthropic API and Claude for Work fall into that commercial group. An API account or a Claude for Work setup therefore does not give you access to it at present. People encounter Anthropic Interviewer as participants on the consumer side of Claude, where they respond to interview questions as part of a research study.